**Acceptance tests for a bash tool session handler**

An application offering Claude the bash tool (`bash_20250124`) must run every requested command itself. The session's state is held on the client side, and keeping the shell alive from turn to turn falls to the application. These tests feed common commands to the handler. Run them in an isolated container or virtual machine as a least-privileged user.

**Test 1: environment persists.** Send `export PATH=$PATH:/new/path && echo $PATH`, then `echo $PATH` as a separate call. Pass if `/new/path` appears both times. Failure means that the handler is not keeping one bash process across calls.

**Test 2: system inspection.** Send `df -h && free -m` for disk and memory figures, then `ps aux | grep python` for running Python processes. Pass if both return output.

**Test 3: file work.** In a fixture directory, send three commands:

- `wc -l *.csv && ls -lh *.csv` to count lines and list sizes of CSV files
- `find . -name "*.py" | xargs grep "pattern"` to search Python sources
- `tar -czf backup.tar.gz ./data` to archive a data folder

Pass if a later call still finds `backup.tar.gz`.

**Test 4: Git checkpoint.** Send `git status && git add . && git commit -m "message"`. Pass if a commit exists. Long-running agent workflows can use Git this way to checkpoint progress and recover from mistakes.

**Test 5: unsupported input.** Send `vim notes.txt`. The session cannot host editors like `vim`, pagers like `less`, password prompts, other commands awaiting stdin, or GUI applications. Pass if the handler refuses the command or times out and restarts the session, then returns a `tool_result` with `is_error` set to `true`.